# Decision guide: which managed key controls MCP servers in Claude Code?

Several Claude Code keys govern MCP (Model Context Protocol) servers, and all of those below are read only from a managed source, meaning settings that your organization deploys. Choose by goal.

**You want your allowlist to be the only one.** Set `allowManagedMcpServersOnly` to `true`. Claude Code then respects only the `allowedMcpServers` value that comes from managed settings.

**You want to hand everyone a server.** Use `managedMcpServers`, available in Claude Code v2.1.259 or later. It gives every user remote MCP servers next to the ones they already have and restricts nothing.

**You deployed `managed-mcp.json` and still want claude.ai connectors.** `allowAllClaudeAiMcps` loads the claude.ai connectors that Claude Code fetches itself alongside that file, where they would otherwise be suppressed.

**You want to decide on skills that MCP servers supply.** `disableDirectMcpSkills` covers skills from MCP servers other than claude.ai connectors. A value of `false` turns them on for Team and Enterprise plans or a cloud provider, and `true` turns them off. These skills need Claude Code v2.1.331 or later, or v2.1.347 or later on a cloud provider.

**You want no servers from user or project sources.** `strictPluginOnlyCustomization` blocks skills, agents, hooks and MCP servers from those sources. `true` locks all four, and an array names the ones to lock.

**You want to close the command-line route.** `disableSideloadFlags` (v2.1.193 or later) rejects `--mcp-config`, along with `--plugin-dir`, `--plugin-url` and `--agents`, at startup. Cloud sessions are handled differently: the session starts, and Claude Code ignores the server-delivered `--mcp-config` servers, with some exceptions.